The type of workload decides the first effort level to try on Claude Sonnet 5.5. A chat product, or anything else where latency matters, tries `low` or `medium`. A well-specified agentic coding job or multistep tool task takes `medium`, rising to `high` when the job is harder or longer. Other work takes `high` from the outset, while `xhigh` and `max` need a measured quality gain in evals to justify them. The Messages API reads this token-spending level from `output_config.effort`.